If a colleague was added to the wrong Claude Enterprise group, the mistake can be undone without removing them from their organization. This works for directly created groups; a `scim` group returns 400, as its membership lives in the identity provider, and naming a user outside the group returns 404. With a `write:rbac_groups` key, call the Admin API's `DELETE /v1/organizations/rbac_groups/{rbac_group_id}/members/{user_id}`. A successful response has `rbac_group_id`, `user_id` and `type: "rbac_group_member_deleted"`.